**I put headers on my Claude Code marketplace's `url` source. Which plugin zip downloads get them, and does my helper script run for every single request?**

Those headers go to archive downloads on the marketplace URL's origin, which means the scheme, host, and port all match. With a marketplace at `https://plugins.example.com/marketplace.json`, a zip on `https://registry.example.com` has a different host and doesn't receive them.

A `headersHelper` on the `url` source, which is a command whose printed JSON object becomes the headers (Claude Code v2.1.238 or later), runs before each fetch of `marketplace.json` and before each archive download on that origin. Claude Code reuses the output of one run for up to 60 seconds, so requests close together can share a single run. The command doesn't run if the marketplace URL doesn't start with `https://`.